The Messages API supports vision (image input) for all Claude models on seven platforms: the Claude API, Claude Platform on AWS, Claude Models on Google Cloud (Anthropic managed), Amazon Bedrock, Amazon Bedrock (bedrock-runtime), Claude Models on Google Cloud (Google managed), and Microsoft Foundry. Three of the seven add conditions. Amazon Bedrock, Amazon Bedrock (bedrock-runtime), and the Google managed offering accept only base64-encoded images and have lower request size limits.